Manual update is sub-mode 3a of the entity-compliance skill in the corporate-legal plugin (`anthropics/claude-for-legal`), started with:

```
/corporate-legal:entity-compliance --update
```

The attorney tells Claude what was filed, when, and for what fee. The skill's example reads: "We filed the Delaware annual report for [Entity] on March 1. Fee was $450." Claude is then to set `last_filed` to the March 1 date, `last_fee` to $450 and `status` to `current`, and to refresh `last_updated` in the tracker's metadata.